**Questions and answers on four Celigo plugin skills**

*Which skill in the Celigo plugin for Claude handles EDI?*
That is building-b2b, which builds Celigo B2B Manager EDI integrations. Its coverage takes in trading partner onboarding, EDI profiles, file definitions, X12/EDIFACT flow patterns, and transaction monitoring.

*What is a Celigo sync, and which skill builds one?*
A sync, also labeled Celigo Data Ingestion, is a managed pipeline that replicates many tables from a source application into a data warehouse. A historical backfill and incremental runs are among its features. The building-syncs skill builds syncs.

*How can an AI agent outside Celigo reach Celigo Tools?*
A Celigo MCP server resource is an endpoint that exposes Tools and builder-mode APIs to external AI agents and MCP clients. The building-mcp-servers skill builds these resources, and it is used for work such as creating MCP servers and linking tools or APIs.

*What does Celigo mean by a tool?*
Celigo tool resources are reusable building blocks. Lookups, imports, transforms, and branching are encapsulated inside them, behind input/output contracts. The skill for building them is building-tools.

*Are MCP servers the only callers of a tool?*
They are not. Flows, APIs, and AI agents can also call Celigo tools, and the list of callers extends beyond those four.